**Q: Where does Claude Science actually run, and does any of our data leave the machine?**

Claude Science is a local application for macOS and Linux. It runs a daemon (a background process) on whichever machine it is installed on: a scientist's laptop, a lab Linux box, an HPC login node, or a cloud VM in your organization's tenancy. The user interface opens in the browser.

Files remain on that host and are read in place. Some data does leave, however: content the agent reads as part of an analysis is sent to Anthropic's API as context, subject to your plan's data-use and retention commitments. All other traffic leaving the host is controlled by an OS-level sandbox whose network egress is deny-by-default.